Next week forty hair salons will connect to a booking-message assistant, and its developer wants each salon's access to renew quietly rather than lapse within an hour.

Refresh tokens do this in Linked billing, the Claude Platform beta where customers pay through their own Claude organization: they get new access tokens without asking the customer again. Two steps are needed. First, in the Claude Console, turn on **Offline access** on the OAuth app's **Permissions** tab, which lets the app ask for the `offline_access` scope. Second, request both scopes when sending each salon to approve:

```
billing:attribution offline_access
```

The developer should flip the setting before the salons link. If it is turned on later, every customer already linked must approve again to provide a refresh token. They aren't unlinked first, and the back end replaces the stored connection ID with the new one from the code exchange.